A florist's checkout page offers to write the card message, using Claude Haiku 4.5. The developer pasted three samples directly beneath the rules, all cheerful birthday greetings ending in an exclamation mark, although customers also order flowers for funerals and apologies.

Two things need fixing in this few-shot prompt, meaning a Claude API prompt that teaches by example. Structure comes first: each sample goes in `<example>` tags and the group in `<examples>` tags, so that Claude can tell them from instructions. Content comes second: examples should closely mirror the real use case, cover edge cases, and vary enough that Claude doesn't pick up unintended patterns such as constant cheer.

```xml
<examples>
  <example>Happy birthday, Nan! Eighty looks wonderful on you.</example>
  <example>Thinking of you and remembering Tom with love.</example>
  <example>I was wrong, and I'm sorry. Dinner on Friday?</example>
</examples>
```